Revenue is the part of the Excel financial model that Anthropic's initiating-coverage skill ranks as most important and most detailed. The skill, found in the equity-research plugin of the financial-services repository on GitHub, has a Task 2 workflow that produces a workbook with six essential tabs, the first being the Revenue Model. The stage that carries the CRITICAL label for importance and detail is Step 2 of that workflow, titled Model Revenue.